Suppose an administrator is ready to give a Claude workspace a customer-managed encryption key (CMEK) but finds no setting for it on that workspace. The thing to check is data retention, because the setting exists solely on workspaces that retain data. Selecting **Standard data retention** for the workspace has to happen first. The setting that this retention choice is a prerequisite for is named **Encryption key**.